**Choosing how to report time to the model**

Whether the model accepts system messages partway through a conversation decides how a Claude API application should report how long a task has been running. If it does, send the reading as a new mid-conversation system message, which is the preferred choice. If it does not, add the reading to the end of the latest user message and do not edit or remove previous readings. This second approach is the in-message form of the elapsed-time clock.